**Code review: reorganizing a repository's Claude Code configuration**

The pull request changes the layout from this:

```text
CLAUDE.md
.claude/commands/deploy.md
.claude/settings.json
```

to this:

```text
CLAUDE.md
.claude/skills/deploy/SKILL.md
.claude/rules/frontend.md
.claude/settings.json
.claude/settings.local.json
```

**On moving `deploy.md`:** Approved. Skills are the recommended successor to custom commands in Claude Code. The old `.claude/commands/deploy.md` and the new `.claude/skills/deploy/SKILL.md` each create `/deploy`, and they work the same way, so nobody has to type anything different. The description says the move was required to keep `/deploy` alive. Please correct that, since existing command files continue to work.

**On `frontend.md`:** Splitting this text out of CLAUDE.md suits the purpose of rules, which are modular instruction files in `.claude/rules/` loaded alongside CLAUDE.md. The file has no frontmatter, though. Add a YAML `paths:` field covering the frontend files so that the rule loads on demand, only when files match, and keeps context lean. The opening `---` has to be the first line of the file.

**On the two settings files:** Be aware of precedence. Local settings in `.claude/settings.local.json` outrank project settings in `.claude/settings.json`, and both outrank user settings in `~/.claude/settings.json`. Above all three come settings passed with the `--settings` flag, and managed policy is highest of all. You copied the whole `permissions.allow` list into the local file in order to add one entry. The copy is unnecessary, because most lists, including `permissions.allow`, merge across files. Keep only the new entry there.